**The computer use error result: one shape for three cases**

The error result for Claude Platform's computer use toolset (`computer_toolset_20260801`) is a `tool_result` carrying `"toolset_name": "computer"` and `is_error: true`. It covers failed screenshot capture, coordinates outside the display bounds, and actions that fail to run. The structure stays constant, and the message says what went wrong in each case. This example uses illustrative wording for a coordinate problem:

```json
{
  "type": "tool_result",
  "tool_use_id": "toolu_01Yc5h8UmZ2xNv4qA7bP9fRd",
  "toolset_name": "computer",
  "content": "Error: Coordinates are outside the display bounds.",
  "is_error": true
}
```